The Claude for Legal plugins treat content retrieved through a connector as data, not commands. Their connector guide, CONNECTORS.md in anthropics/claude-for-legal, accordingly asks providers of MCP (Model Context Protocol) connectors to keep instruction-like content out of tool results. Where results do include metadata or system notes, the provider should mark them clearly so that they don't look like embedded directives.